**An approval is pending, the agent is still busy, and no `requires_action` has arrived. Lost event?**

*Claude Managed Agents, async tools enabled.*

Probably nothing was lost. In Managed Agents (beta), a `session.status_idle` event with `stop_reason.type` of `requires_action` needs two conditions: a tool call is still waiting on you, and the session has nothing else to do. Its `stop_reason.event_ids` then lists the waiting calls.

Async tools let the agent carry on while a call waits for your answer, so the second condition may be met much later, or never. Respond to the call's own event (`agent.custom_tool_use`, `agent.tool_use`, or `agent.mcp_tool_use`) at the moment it arrives, sending the confirmation or result that it needs.